# What a self-hosted Claude Code runner needs in CPU and memory

A self-hosted environment (public beta on Team and Enterprise plans) runs Claude Code cloud sessions on runners that you deploy inside your own network. When you size the container or host for a runner, the sessions are the thing to size for. The runner process has a supervisory job: it polls for work, prepares each session's checkout, runs your lifecycle hooks, and starts and supervises the session processes. The load comes from the sessions, and each session is a Claude Code process together with everything it launches, such as builds, test suites, package installs and MCP servers.

For a single session, the suggested starting values treat memory and CPU differently, because the kernel enforces the two limits differently.

**Memory** starts at a request of 4 GiB and a limit of 4 GiB, which meets the 4 GB minimum in Claude Code's system requirements. The request and the limit stay equal so that the scheduler accounts for all the memory the container can use. A container that reaches its memory limit has processes inside it killed by the kernel, and that can end a session in the middle of its task.

**CPU** starts at a request of 2 CPUs and a limit of 4 CPUs. The gap lets a session burst above its request during builds. At the CPU limit the kernel throttles the container and kills nothing, so sessions slow down and keep running.

These numbers are a starting point rather than a requirement. Builds and tests are usually the largest and most variable share of a session's load. Run a representative build of your repository, record its peak CPU and memory, and raise any value that leaves no room for the Claude Code process on top of that peak.